**Timeline: the lead cables in Lake Tahoe and their removal**

The Tahoe Lead Removal Project, a small North American community group, campaigned to get decommissioned lead telecommunications cables out of Lake Tahoe. Anthropic profiles the group in a Claude Enterprise case study listed under the industry category "Beneficial Deployments." The case study says the group used Claude to analyze decades of technical documentation and regulatory requirements, which demonstrated community readiness and convinced AT&T to remove six miles of toxic lead cable. The main dates follow.

- **1920s:** Bell Systems technical papers from this decade held information that the project later needed. The group had Claude process them to extract details on cable design, choice of materials and original environmental considerations. Project organizer Evan Dreyer described them as "extremely long and complex documents where I was essentially looking for a needle in a haystack," written in language that is not intuitive to modern readers.
- **1955:** The lead cables were laid.
- **1980s:** The cables fell out of use.
- **2021:** A lawsuit was filed, compounding an already complex environmental and regulatory situation.
- **September 2024:** AT&T announced plans to proceed with removal, just days after the first regulatory authorization was received.
- **November 2024:** AT&T completed the physical removal of over six miles of lead cable. The work took less than two weeks and ended what Anthropic's case study calls a 70-year environmental issue.